**Do chats and the Activity Feed use separate user identifiers?**

*The Activity Feed talks about "actors" and chats talk about "users". For an eDiscovery tool on the Compliance API, must I resolve each person twice?*

Once is enough. The `user_...` IDs returned by List organization users are accepted in the Activity Feed's `actor_ids[]` filter, and the same IDs work in the `user_ids[]` filters on chat and message retrieval and on the remote session list. Only the parameter name differs.

A typical eDiscovery flow has three steps:

1. List users for one or more organizations.
2. Filter that list against your own external records.
3. Feed the resulting IDs into chat and project queries.

The local session list is the exception, since it has no user filter.